**Q: Typed `/code-review ultra auth` as a hint. Got a branch error. Why?**

One word isn't treated as a hint. Ultrareview, the research preview cloud code review in Claude Code, can keep your text as a note describing your work, but only when the text has more than one word and isn't a branch name or PR reference. Claude Code reads a single word as a branch name or PR reference, so it looked for a branch called `auth`.

This rule also catches typos: a mistyped branch name produces an error suggesting the closest branch name, rather than launching a review with the typo as a note. To pass a note, use several words:

```text
/code-review ultra check my auth changes
```